The `tools` parameter of a Claude Messages API request is where the web search tool gets declared. Its entry has a versioned `type` and the name `web_search`. In Python, with `claude-opus-5-6`:

```python
client = anthropic.Anthropic()

response = client.messages.create(
    model="claude-opus-5-6",
    max_tokens=4096,
    messages=[{"role": "user", "content": "What did the central bank announce this week?"}],
    tools=[{"type": "web_search_20260318", "name": "web_search"}],
)
print(response)
```

Any web search setting, including `max_uses`, domain lists and `user_location`, is written as another key on that same entry.